A freelance developer asks for a client's Claude API costs over a long period and receives only seven days. His workaround is a loop that shifts the start date by a week each time. The legacy Get Cost Report endpoint, `GET /v1/organizations/cost_report`, already supports paging. A page holds at most `limit` buckets (default 7, maximum 31). When a response has `"has_more": true`, its `next_page` field holds an opaque cursor, which he passes as the `page` query parameter in the next request:

```bash
curl -G https://api.anthropic.com/v1/organizations/cost_report \
    -H 'anthropic-version: 2026-10-21' \
    -H "Authorization: Bearer $ANTHROPIC_API_KEY" \
    -d 'starting_at=2024-10-30T23:58:27.427722Z' \
    -d 'page=page_MjAyNS0wNS0xNFQwMDowMDowMFo='
```

He repeats this until `has_more` is false, at which point `next_page` is `null`. For new integrations, the endpoint to use is `GET /v1/organizations/analytics/cost` in the Usage and Cost Analytics API.